"Continue exactly where you left off." is an example of the new user turn that resumes a cut-off response on a current Claude model (Claude Opus 5.5, Claude Sonnet 5.5, Claude Fable 5.1 or Claude Haiku 5.5). In the Anthropic Python SDK, the turn is a user message:

```python
{"role": "user", "content": "Continue exactly where you left off."}
```

It takes the place of an assistant prefill, which is a request ending with an assistant message. Current models reject prefill with a 400 error. Because they allow `max_tokens` values up to 128K output tokens, this step is needed only when a response is still truncated.